The S&P Global tear-sheet skill in anthropics/financial-services defines ten intermediate files for storing retrieved data in `/tmp/tear-sheet/`, but it does not require all of them on every run. The skill supports four audience types (Equity Research, IB/M&A, Corp Dev and Sales/BD), and its reference files define which query steps apply to each. Any file that is not relevant to the current audience type need not be created.